**When an earlier allow outlasts a new exclusion in srt**

Exclusion lists change: the built-in list grows, or a user adds an exclusion. If Anthropic Sandbox Runtime (srt) on Windows (alpha) allowed a path during an earlier profile-grant run and can no longer write that path's access list, the old allow stays in place on what is now an exclusion. The same outcome follows when a directory granted as a whole gains an exclusion beneath it and cannot itself be rewritten. Among the objects the grant cannot change, this situation, a protected path left readable by srt's own entry, is the single one that requires action.